A physician reviewer receives pages of pasted clinic notes and wants them sorted into something she can compare with coverage rules. Step 3 of the Intake & Assessment subskill in the Prior Authorization Review skill, from the anthropics/healthcare repository, has Claude parse the documentation into seven categories:

1. Chief complaint, the primary reason for the service.
2. Diagnoses, with severity.
3. Clinical findings: labs, imaging and exam findings, with dates.
4. Prior treatments: therapies tried, dates and outcomes.
5. Severity indicators: symptoms, functional limitations and progression.
6. Medical history, including comorbidities.
7. Provider assessment: clinical reasoning and justification.

The medical necessity step later searches this extracted data for evidence on each coverage criterion. After extraction, Claude shows a short summary that counts the key findings and prior treatments it found.